Provisioning cloud resources takes a ticket and a week at a knitting-pattern marketplace, so the developer of its pattern-explainer feature hopes to skip that step and let Anthropic hold whatever needs holding.

That isn't possible for the setup the marketplace chose, Enterprise Frontier Safeguards (EFS, in beta). EFS requires a Safety data bucket: a bucket in the company's own cloud account that a workspace uses for Sealed Safety Data, meaning prompts, responses, and model reasoning encrypted in Anthropic's format. Keeping that data in such a bucket is called customer-owned storage. A workspace on Anthropic-managed storage isn't on EFS.

The developer files the ticket. On Claude Platform, the bucket can be in Amazon S3 or Google Cloud Storage. He connects it under **Storage destinations** on the Claude Console's Data retention page, then selects it for the workspace under **Sealed Safety Data storage**.